**The slug name is too cramped to explain what our service account does. Is there somewhere to leave a note for other admins?**

Yes, use `description`. When you create a service account with the Claude API's beta endpoint `POST /v1/organizations/service_accounts`, this optional body parameter takes free text of up to 2000 characters, and it may also be null. Unlike `name`, it isn't limited to lowercase letters, digits and hyphens:

```json
{
  "name": "ci-deploy-bot",
  "description": "Runs deploys from our CI pipeline"
}
```

The `BetaServiceAccount` object that comes back includes a `description` field alongside `name` and `organization_role`.